**Briefing for practice group leaders: what the Claude summarization project needs from lawyers**

Engineering is building a tool on the Claude API that summarizes agreements. Four parts of the work depend on legal staff.

**Define success.** A prompt is ready for production when a systematic, empirical evaluation says so, and that evaluation rests on success criteria that this group should set. It combines quantitative and qualitative methods. Three automated measures (ROUGE, BLEU and contextual embedding similarity) compare Claude's output with reference summaries, the benchmark versions that experts write.

**Supply references and a rubric.** Please nominate attorneys to write the reference summaries. We also need help with a scoring rubric for LLM-based grading, in which a language model such as Claude rates generated summaries. The rubric can be tailored to our practice, and accuracy, completeness and coherence are typical factors.

**Read a small sample.** Expert review of generated summaries is expensive and time-consuming at scale. A common approach is to review only a few as a validation check ahead of deployment, and that is all we request.

**Approve the notice.** A mistaken summary could create legal liability for the firm or for clients. We ask this group to assess those implications and to approve wording that makes two points: the summary was generated by AI, and a legal professional should review it.

**One practical question.** Our prototype follows Anthropic's example, which extracts text from PDFs. Real files may be Word documents, text files or something else. Tell us which formats your matters involve, because the extraction pipeline has to convert all that it expects to receive.